`compact-2026-01-12` is the Claude API beta for compaction, a feature that summarizes a long transcript, and the matching type is `compact_20260112`. Neither identifier has any role in context editing, which is a separate beta feature enabled with `context-management-2025-06-27`. The two features treat old material differently. Compaction produces a summary, while context editing prunes stale tool results and thinking blocks and puts nothing in their place.